Whichever cloud serves the model, the admin consent for mail and calendar access in Outlook does not change. The reason given by the claude-for-msft-365-install plugin is where the token lives: it remains in the user's Outlook client, and neither the gateway nor Anthropic is ever sent it. The token in question is the Microsoft Graph token, since Graph is the route by which Claude for Outlook reads a user's mail and calendar.